A watch, in Claude Code, is Claude's ongoing work on your pull request. It begins in one of two ways: after the review that `/ship` runs, or when you type `/steward`. Because a watch runs inside your session, the Claude Code prompt is where you check on it and where you stop it. Claude works with your sign-ins for the whole watch, so what it does on the pull request appears under your name.